**Case study: an inspection agent on a slow field connection**

Technicians at a maintenance company use a tablet app that drives a multi-turn agent on the Claude API. The tablets upload photos and logs over a slow uplink, and one inspection takes many model calls.

The team began from the number of calls. Each call in a multi-turn agent pays its own time to first token (TTFT), the wait before output begins, so call count is often the dominant latency term. Agent-loop work aims at fewer calls and at calls that overlap, and the team pursued both.

For the calls that remained, they considered a message thread, which lets every call after a conversation's first send only its new messages. Its benefit is lower TTFT as the client sees it, on those later calls only. That limited where to look. The app's single-call part lookup could not improve. The wait on an inspection's opening call could not improve either. A screen that rebuilt history before each request was ruled out, and short chats were expected to give a "can't tell" result.

Timing needed care in three places. Each continued call requires the last response's ID, so the team timed complete inspections in the app's own instrumentation; running whole conversations on an eval would also have served. The clock started before a request was sent. Tests ran over the uplink that the tablets use in production.

An engineer had suggested testing from headquarters for convenience. The team declined, because a different connection, like a clock started after sending, misses the upload time that the thread removes.